**main.log names a rejected referrer host**

When Claude Desktop's `main.log` reports a rejected referrer host during sign-in to a managed MCP server, the identity provider is finishing the sign-in from a different host than its authorization URL uses. The administrator fixes this by copying the hostname from the log into the server's OAuth settings, in the field called **Additional redirect referrer hosts**. More than one hostname can be listed there as a space-separated list.